Ves Stoyanov, Head of AI at Tome, said that Claude "consistently delivered better results" when Tome compared it to other models for generating sales strategies. By his account, Claude "was better at citing specific information from the source documents instead of making things up." He also said it could handle a larger volume of input data through its longer context window. Anthropic's Tome case study, which quotes him, does not name the Claude model version that was compared.